After a disputed refund, a risk team lead asks a simple question: what did the agent decide, and what happened along the way? Her developer has to piece the answer together from console output and a separate log file, neither of which sits near the transaction data.

The fraud-review agent in the Claude Cookbook's MongoDB Atlas recipe for Claude Managed Agents avoids that scatter. It records its decisions and an append-only audit trail in the same Atlas cluster that it retrieves from. One cluster is therefore both the agent's system of record and its audit backbone.

In the Python notebook, shared helpers that shape the decision and audit documents come from the adjacent `mongodb_on_cma/` package, so the notebook must run from a clone of the repo:

```python
from mongodb_on_cma import (
    build_audit_event,
    build_decision_doc,
)
```